**Q: We create new workspaces all the time. How do I get one OpenTelemetry destination in the Claude API to cover the whole organization without maintaining a list?**

Set `workspaces.type` to `"all"` on the telemetry destination (Claude API, beta):

```json
"workspaces": {
  "type": "all"
}
```

With that type, the destination covers every workspace of the organization. The coverage takes in the default workspace, archived workspaces and any workspace created later, so new ones need no extra step. An `"all"` destination has no workspace list, and it doesn't take `workspace_ids`. If you update an existing destination to `"all"`, its workspace list is emptied.